To tell Claude what arguments a weather lookup accepts, a developer at an outdoor cinema company has started typing a JSON schema by hand into a Go string. Escaped quotes and nested braces pile up for a tool that takes one city name.

With the tool runner in the Anthropic Go SDK, a beta feature that runs tool use loops automatically, the input schema comes from an ordinary struct. The SDK generates it from the struct's `jsonschema` tags:

```go
type GetWeatherInput struct {
    City string `json:"city" jsonschema:"required,description=The city name"`
}
```

The `json` tag names the field `city`. The `jsonschema` tag marks it as required and supplies its description. The developer then uses `GetWeatherInput` as the input type of the handler passed to `toolrunner.NewBetaToolFromJSONSchema`, and the handler reads the value as `input.City`. The handwritten schema string can be deleted.